**Where to find MCP server examples and the specification**

Developers building an MCP server for Claude often want working implementations to study. Examples of server implementations come in two languages: Python, in the repository github.com/modelcontextprotocol/python-sdk, and TypeScript, in github.com/modelcontextprotocol/typescript-sdk. For the rules of the protocol, modelcontextprotocol.io holds the specification. The two repositories are the Model Context Protocol's SDKs, and like the specification they describe the protocol in general and not Claude's own client.